Numeric status/error codes from the native layer are what a React Native app receives when it tries to join or start an embedded Zoom meeting. Code that checks the outcome therefore reads a number. The calls that behave this way are `joinMeeting` and `startMeeting` in the `@zoom/meetingsdk-react-native` wrapper, as noted by the `zoom-meeting-sdk-react-native` skill of the partner-built Zoom plugin in Anthropic's GitHub repository anthropics/knowledge-work-plugins.